**Q: What's the bigger picture for Coinbase and AI? I'd love to know how they describe their ambitions.**

Varsha Mahadevan, Senior Engineering Manager at Coinbase, summed it up in Anthropic's case study: "Our vision is two-fold: AI support for every customer and employee." On the employee side, Mahadevan said that "AI frees up hours each week for employees across various roles." On the customer side, Mahadevan stated the company's expectation for Claude: "We think Claude will help Coinbase build solutions for different customer segments and bring a billion customers to the crypto economy." The billion figure is an ambition that Coinbase expects Claude to help with.